Imagine two clusters that serve one Claude Enterprise MCP tunnel and share a single certificate authority (CA). You retire one cluster, and at that moment requests fail on the cluster you kept. One action produces this result: an Owner revoked the shared CA while an install still used it. Recovery takes one of two forms. Either an Owner adds that CA back, or you replace the CA.